Every month Tomás publishes a newsletter about supply chains. He has no footage of himself and wants a short video version for LinkedIn, one that makes sense to someone scrolling with the volume off.

The Descript plugin for Claude includes article-to-video for this job. According to the plugin's Claude marketplace listing, it turns a blog post, article, or newsletter into a short video with the key points shown as on-screen text over stock b-roll and music. B-roll is supporting footage, and here it is stock material, so Tomás's text is the starting point. The listing says the result is made for sound-off feeds like LinkedIn and Instagram, and the on-screen text carries his points when nothing is heard. He directs Descript from Claude by describing the video he wants from the newsletter.